**Q: My chat UI sits on top of the TypeScript Claude Agent SDK. When someone pastes a log under their question, can I keep that separate from what they typed? I'd also like to tell Claude Code's own slash commands apart from the others in my menu.**

Both became possible in version 0.3.277 of the TypeScript Claude Agent SDK. That release added `pasted_content` to `SDKUserMessage`, the type for user messages. It holds text the user pasted rather than typed, and that text is appended after the typed prompt.

For the menu, look at `builtin` on each `SlashCommand`. The field arrived in the same version and is set when a command is built into Claude Code. It is optional, so your code should handle commands that don't carry it.